A graduate student noticed that his classmates' Macs picked up new versions of Claude Science without any effort, while the department Mac he used stayed on an old one. His account on that machine couldn't change the installed app.

That is the expected behavior of the Claude Science desktop app when it opens in its own window on a Mac. If the member's account can't write to the app or its folder, the app doesn't check for updates in the background. A manual route remains: choose **Claude Science > Check for App Updates…**. macOS then asks for an administrator's password to install the update, so the student needed someone with that password at the keyboard.

The standalone app has since closed. Its access period ended December 16, 2026, or January 8, 2027 for Enterprise, and Claude Science is now in Claude.